"Scaling agentic coding across your organization," Anthropic's guide with insights as of August 2025, recommends an order of steps for adopting agentic coding. An organization starts small with a pilot group, builds its internal expertise, and creates the infrastructure for success. After that it scales deliberately, using hackathons and internal champions to drive adoption.